**Briefing: the Swagger Contract Testing plugin**

Swagger Contract Testing is a plugin in the Claude marketplace, found at claude.com/marketplace/plugins/swagger-contract-testing. Its listing describes it as an expert assistant for PactFlow and Pact contract testing.

**Scope.** The listing names six subjects that the plugin covers:

- consumer-driven contracts
- provider verification
- can-i-deploy
- BDCT, short for Bi-Directional Contract Testing
- the Drift CLI
- OpenAPI spec parsing

It also points out that specialized agents for reviewing and generating pact tests are part of the package.

**Placement and developer tier.** The marketplace files the plugin under three categories: Engineering, APIs and Code. Its developer tier is Verified, the label for plugins that come from developers whose identity Anthropic has verified.

**Agents.** Six agents come with the plugin. In alphabetical order they are `bdct-tester`, `pact-coverage`, `pact-generator`, `pact-implementor`, `pact-maintainer` and `pact-reviewer`. Five of the six names begin with `pact-`, and `bdct-tester` is the exception.

**Local component and hooks.** One included component, named Smartbear, runs on the user's computer. Two hooks are included as well, and each is tied to a particular moment. `SessionStart` runs when a session starts, and `PostToolUse` runs after a tool call.